"Solving problems faster, strengthening our controls, and giving our people more time to focus on judgment and insights that matter most" is how one executive summed up using controllers' expertise in a new way with Anthropic. She said her firm had moved past discussing what AI might do and was watching it handle some of Finance's most time-consuming work in production, adding, "And we're just getting started." The speaker, quoted in an Anthropic article of December 18, 2026, was Morgan Stanley's Chief Financial Officer, Sharon Yeshaya.